**We both sell and buy. If I tell the commercial-legal plugin "both" during onboarding, it walks me through the two playbooks in one sitting, right?**

No, it builds one side first. In the cold-start interview of the commercial-legal plugin (Anthropic's claude-for-legal repository), picking both makes Part 2, the playbook questions, run once for sales-side, with answers written to `### Sales-side playbook`. You build the purchasing side afterward with:

```
/commercial-legal:cold-start-interview --side purchasing
```

Someone who picks only one side also gets a single run of Part 2. The answers go to the matching subsection of the practice profile, and the other subsection keeps its placeholder pointer.